**Q: Three Claude models are tagged "limited availability". What does the tag mean in practice?**

The tag appears on Claude Mythos 5.2, Claude Mythos 5.1 and Claude Mythos 5. Limited access means that a model is available only to organizations verified through Anthropic's verification programs. The [Cyber Verification Program](https://support.claude.com/articles/14604842) is one example of such a program.

To request access, your organization applies to the program that covers its use case, so the first step is to identify which program that is.

Each Mythos model has the same listed rates as the Claude Fable model with the matching version number. Claude Mythos 5.2 and Claude Fable 5.2, for example, both cost $8 per million base input tokens and $40 per million output tokens in USD.